**We want each Claude Code session on our self-hosted runners to get AWS access as the person who started it. What should the wrapper look like?**

Decode the creator's stable Anthropic user ID from the session JWT, exchange it for short-lived credentials, and stop if either step fails:

```bash
#!/bin/bash
CREATOR_SUB=$("$CLAUDE_RUNNER_CLAUDE_BIN" self-hosted-runner decode-token \
 | jq -re '.act.sub // "" | select(startswith("user:"))') \
 || { echo "decode-token: verification failed or no human creator" >&2; exit 1; }

creds=$(your-sts-helper assume-role --subject "$CREATOR_SUB") \
 || { echo "credential exchange failed" >&2; exit 1; }
eval "$creds"

exec "$CLAUDE_RUNNER_CLAUDE_BIN" "$@"
```

Here `your-sts-helper` stands for your own exchange tool. The filter requires a human creator, so bot and agent sessions are refused. Behind a self-hosted Agent Proxy, `decode-token` needs a runner that registers directly. Self-hosted environments are in public beta on Team and Enterprise plans.